A mobile developer at a furniture retailer has been asked to put the company's Zoom support bot inside its iPhone app, and part of the codebase is still Objective-C. She wants to know which piece of the partner-built Zoom plugin for Claude, found in Anthropic's knowledge-work-plugins GitHub repository, addresses that job.

The match is the `virtual-agent/ios` skill, stored at `partner-built/zoom-plugin/skills/virtual-agent/ios/SKILL.md`. It covers Zoom Virtual Agent iOS integration via WKWebView, the web view in which the app loads the campaign URL. Its description names four uses: Swift/Objective-C script injection, message handlers, `support_handoff` relay, and URL routing policies. Her mixed codebase fits, since both languages are named. The skill also links to Zoom's official docs at https://developers.zoom.us/docs/virtual-agent/ios/.